**Claude Tag audit: what it reports**

A Claude Tag audit is a review of how Claude is configured in an organization's Slack, carried out with the Claude Tag API. It produces three findings: the settings in force in each channel, the level that supplied each value (channel, workspace or the organization-wide Slack defaults), and the places where each Claude Tag Bundle is attached. A Bundle is a named set of access, such as connectors and repositories. The API is in beta and is open to Claude Enterprise organizations only.